**I was looking at The Economist - Graphs plugin for Claude. I assume it only gives one national approval number for Trump, with nothing for individual states or policy areas. Is that right?**

No, the listing in the Claude marketplace describes wider coverage than that. According to it, The Economist - Graphs provides information on President Trump's popularity at the national level and also at the state level. The listing adds that information is available on various issues, and it gives the economy, health care and immigration as examples. Those three are introduced with the word "including", so they are not presented as a complete list. The data comes from The Economist's Trump tracker, which the plugin retrieves and visualises.